**Why a connector's app can't use the camera or microphone on Android**

If an app displayed inside a Claude conversation on Android can't use your camera or microphone, that is the expected behavior, because Claude for Android gives connector apps no use of either one. Claude for iOS handles it differently: access is possible there, on the condition that the user allows it first. The apps covered by this platform rule are those supplied by interactive connectors, which show a connected service's own app in the chat.